Disputes on PayPal are covered by three tools that an AI agent can use. Listing disputes corresponds to `list_disputes`, fetching one to `get_dispute`, and accepting a claim to `accept_dispute_claim`. The trio is part of the tool list that the Claude marketplace shows for the PayPal MCP server, a Model Context Protocol server that can be added to Claude.